**`resp.Content` and `resp.ContextManagement`: two reports in one `BetaMessage` (C#)**

`resp.Content` and `resp.ContextManagement` each describe part of the context management in a beta Claude API response in the Anthropic C# SDK. The first may include a `BetaCompactionBlock`, which represents compaction. That block's own `Content` can hold secrets and must never be displayed or logged. The second is nullable and holds context-edit metadata: a collection named `AppliedEdits`, in which every entry has a `ClearedInputTokens` value.

```csharp
foreach (BetaContentBlock block in resp.Content)
{
    if (block.TryPickCompaction(out BetaCompactionBlock? compaction))
        Console.WriteLine($"compacted: {compaction.Content is not null}");
}

if (resp.ContextManagement is { } ctx)
{
    foreach (var edit in ctx.AppliedEdits)
        Console.WriteLine($"cleared {edit.ClearedInputTokens} tokens");
}
```